**Q: Is switching off Claude's chat search or memory a one-way decision?**

No. In Claude's legacy memory experience, still used by a small number of Team and Enterprise organizations, you can disable past chat search and memory and enable them again whenever you need them. Both controls are in Settings > Your Claude, or Settings > Capabilities in the older Settings layout. The search toggle is labeled "Search and reference chats."

Two limits apply to memory. Choosing "Reset memory" when you disable it permanently deletes all memories, so re-enabling it starts from scratch, whereas "Pause memory" keeps them. And if an owner has disabled memory for the whole organization, you can't turn it back on yourself.